**Is the Safety Case deadline counted in business days? Our review team is off on weekends.**

Weekends count. A platform running Enterprise Frontier Safeguards (EFS, in beta) gets 7 calendar days to respond to a Safety Case, the item that appears when automated review finds possible misuse. Miss that window and Anthropic may take action.

On Claude Models on Google Cloud (Google managed), your team responds through storage, because the Safety Cases API isn't available there. Investigate the case from `gs://YOUR_BUCKET/review-cases/`, then save a response file in that same bucket at `gs://YOUR_BUCKET/review-responses/CASE_ID.json`. Take `CASE_ID` from the case's `id`, which is a UUID and has no `rvc_` prefix.